An organization that brings its own storage through Enterprise Frontier Safeguards still has some data that falls outside that offering's coverage. The prompts and responses of agent sessions are an example: Anthropic keeps them along with the rest of every session's data, and Enterprise Frontier Safeguards does not extend to them. The sessions concerned are those run by the Claude Managed Agents service.